**Q: All of our customer's calls succeed, so their data must be hitting their own EFS bucket and key. Right?**

No, an accepted request doesn't show that. With Enterprise Frontier Safeguards (EFS) on Claude Platform, a workspace that isn't linked to the customer also accepts their requests. That unlinked workspace then applies its own key, its own bucket, and its own retention settings to the customer's data.

Two things have to hold for the customer's bucket and key to be used. The requests go through the workspace that you linked to that customer, and each request carries the customer's user profile ID. The real evidence comes from the bucket: send test requests that way and have the customer look for the new objects, which can take a while to appear.